**Bundle Domain path in the Claude Tag API**

A Bundle Domain is an entry by which a Claude Tag Bundle allows or blocks requests to hosts. In the beta Claude Tag organization API, each one has its own path, built from the Bundle's `bundle_id` and the entry's `domain_id`. Three methods act on that path:

```
GET    /v1/organizations/claude_tag/bundles/{bundle_id}/domains/{domain_id}
POST   /v1/organizations/claude_tag/bundles/{bundle_id}/domains/{domain_id}
DELETE /v1/organizations/claude_tag/bundles/{bundle_id}/domains/{domain_id}
```

GET is Get Bundle Domain and retrieves the entry. POST is Update Bundle Domain and changes it. DELETE is Delete Bundle Domain and removes it.